Articulate, the Claude marketplace plugin that connects Claude to Articulate for building interactive training, provides two tools. Their names are:

- `generate_course_outline`
- `list_courses`

No other tools appear in the plugin's listing. The two names mirror the plugin's two key use cases, which are creating a training outline and listing trainings.